**Q: Each participant tile in a Zoom Custom UI layout on Windows is its own little window, isn't it? I was planning to move them around like normal child windows.**

They aren't windows. In Custom UI mode of the Zoom Meeting SDK for Windows, where your app supplies the meeting window, video elements such as the Active and Normal elements are logical render regions within a single Direct3D (D3D) surface. That surface belongs to the video container, the child window the SDK creates inside your parent window. To position a tile, call `SetPos(RECT)` on the element. The Zoom plugin for Claude explains that this call tells the SDK's compositor where to place each video texture within the container.